A utilization review nurse at a health plan starts most mornings with a queue of requests from clinics asking the plan to approve a service in advance. She wants help getting each case to a point where she can judge it and sign off.

The Prior Authorization Review Skill (`skills/prior-auth`) is built for this work. It is a Claude Code skill in Anthropic's Claude for Healthcare plugin, kept in the GitHub repository anthropics/healthcare, and it helps automate a payer professional's prior authorization (PA) review. The skill processes incoming PA requests from healthcare providers, validates medical necessity against coverage policies, and generates proposed authorization decisions with complete documentation. Those proposals go to the professional for review and sign-off, so the nurse still makes the call. The plugin as a whole is experimental and is not validated for clinical use.